**I copied Anthropic's Python sample for Sign in with Claude and it ends at `return response.json()["id_token"]`. Is something missing?** *I can't find any code that inspects the token.*

One step is left for you to write. The sample code doesn't cover ID token validation, and your back end has to do it before using any claim. The ID token is a JSON Web Token (JWT) that Anthropic signs, so verify the signature with a JWT library. Then reject the token unless four claims all pass: `iss` is `https://identity.anthropic.com/users`, `aud` is your client ID, `exp` is in the future, and `nonce` equals the value you stored when the sign-in began. Sign in with Claude is a Beta Service, so its endpoints, parameters and behavior can change.